**Q: What do I gain from the longer commercial-legal interview compared with the quick one?**

The 15-minute full setup of Anthropic's commercial-legal plugin adds your team's own answers where the 2-minute version uses working defaults. According to the cold-start-interview preamble, it adds:

- Your real playbook positions on LoL (limitation of liability), indemnity, DPA (data processing agreement), term and governing law, calibrated to your side, sales or purchasing.
- Your one-thing deal-breaker.
- A full escalation matrix with dollar thresholds and automatic escalations.
- Your house style and the destination for renewal alerts.
- Positions extracted from your signed agreements.